`OTEL_METRICS_INCLUDE_ENTRYPOINT` and `OTEL_METRICS_INCLUDE_VERSION` are opt-in environment variables for Claude Code's OpenTelemetry output. With `OTEL_METRICS_INCLUDE_ENTRYPOINT` set to `true`, the session entrypoint is added to metric and event attributes. With `OTEL_METRICS_INCLUDE_VERSION` set to `true`, the Claude Code version is added to them. Both attributes are excluded by default, so neither shows up until its variable is set.

```bash
export OTEL_METRICS_INCLUDE_ENTRYPOINT=true
export OTEL_METRICS_INCLUDE_VERSION=true
claude
```